Repository links and CI/CD mentions are the clues to watch for when working out which source control tool a company uses while customizing a plugin for it. The suggested searches are "pull request" OR "merge request" and, by product name, "GitHub" OR "GitLab" OR "Bitbucket". These patterns make up the source control entry of `search-strategies.md`, the reference file that the cowork-plugin-customizer skill carries in Anthropic's knowledge-work-plugins repository.